**Our web app, job runners and token refresher all share one vault path. Fine to put Claude customer tokens there too?**

Use a tighter location. With Linked billing in the Claude Platform OAuth beta, the secret store for customer tokens should be readable by one service only: the one that refreshes them. Four values go in it for each customer: the access token, the refresh token, and the expiry time of each. The restriction matters because anyone who gets hold of an access token can bill that customer until the token expires, which can be up to 1 hour. A path shared by three services puts every customer's tokens within reach of all three.